On a new laptop, a research coordinator has just added Anthropic's Claude for Healthcare plugin and wants to read Word files, spreadsheets and rich-text documents as plain text. She asks what has to be installed first.

The plugin's doc-extract skill, which turns document files into text, needs one setup step, done once in the skill's directory:

```bash
cd <this skill dir> && bun install
```

That command pulls two packages. The first is liteparse, published on npm as `@llamaindex/liteparse`. It provides the `lit` bin and handles PDF, DOCX, XLSX and PPTX files, with OCR (optical character recognition) included. The second is rtf-to-text, which handles RTF files. Between them, they cover the Word, spreadsheet and rich-text files the coordinator has in mind.